**The `resource` block in a Claude Agent SDK custom tool result**

A `resource` block is one of the block types that a custom tool handler in the Claude Agent SDK (Python or TypeScript) can place in its result's `content` array. It embeds a piece of content identified by a URI, and the content itself travels inline in the block's `text` or `blob` field. Use it when the tool produces a generated file or a record from an external system. The `blob` field, for base64-encoded binary content, works only in TypeScript; the Python SDK drops binary resources from the tool result and logs a warning.